**Q: I keep bouncing between our ticket system, my editor and the test runner. Can Claude Code take a ticket from start to finish, or do I have to paste the ticket text in?**

Claude Code can read the ticket, implement the fix and validate it in one conversation, with no tool switching. The condition is that your issue tracker must be connected through MCP, the connector mechanism that lets Claude Code query the tracker. You set that connection up in `.mcp.json`, and it's a one-time configuration. With the tracker connected, a prompt like this starts the work:

```
> what's the top-priority issue assigned to me?
```